A `message_batch` object is what Claude's Message Batches API returns on creating a batch. Its `processing_status` begins as `in_progress`, `expires_at` falls 24 hours after `created_at`, and `ended_at`, `cancel_initiated_at` and `results_url` are all `null`.

```json
{
  "id": "msgbatch_01HkcTjaV5uDC8jWR4ZsDV8d",
  "type": "message_batch",
  "processing_status": "in_progress",
  "request_counts": {
    "processing": 2,
    "succeeded": 0,
    "errored": 0,
    "canceled": 0,
    "expired": 0
  },
  "ended_at": null,
  "created_at": "2024-09-24T18:37:24.100435Z",
  "expires_at": "2024-09-25T18:37:24.100435Z",
  "cancel_initiated_at": null,
  "results_url": null
}
```